**I've got flights in one app, the hotel in an email and museum tickets as PDFs. Does Tineo actually pull all of that together, or is it just for flights?**

It covers more than flights. According to its Claude marketplace listing, Tineo brings flights, stays, transport, activities, tickets and travel documents into one shared itinerary, a single record of the trip that the people traveling can see. You can build that itinerary with friends and with an AI assistant such as Claude, and keep updating it as plans take shape. So your flights, the hotel and the museum tickets can all sit in the same trip, and later additions go there as well. You need a Tineo account to use it with Claude.